**Q: If I subset to highly variable genes before totalVI, my understanding is that only the RNA gets trimmed and every protein stays in. Correct? And how many genes should I keep?**

Correct. Highly variable gene (HVG) selection applies to RNA, and totalVI uses all proteins regardless of HVG. The totalVI reference in the scvi-tools skill of Anthropic's Bio-Research plugin selects 4000 genes, with a comment to use more genes for CITE-seq. It works from the raw `counts` layer with the `seurat_v3` flavor, and passes `batch_key="batch"` only if that column exists in `adata.obs`:

```python
sc.pp.highly_variable_genes(
    adata,
    n_top_genes=4000,  # Use more for CITE-seq
    flavor="seurat_v3",
    batch_key="batch" if "batch" in adata.obs else None,
    layer="counts"
)

adata = adata[:, adata.var["highly_variable"]].copy()
```

The final line subsets the object to the selected genes.